**Project memory in Claude**

Project memory is the memory that belongs to one Claude project, and every project has its own. During work inside a project, Claude draws on two sources: that project's memory and the user's memory from chats outside of projects. Memory from other projects is not used. Turning off "Use account memory" under Memory on the project's page makes the project's memory fully separate. On Team and Enterprise plans, owners control whether memory is available.